An office administrator with some scripting experience hopes to have Claude fill in a room-booking web form using a sample she found on GitHub. The example driver in the Browser Toolset Quickstart (anthropics/claude-quickstarts) cannot do that, because it leaves out typing and form input. It implements only five tools of the browser toolset in order to show the interface.

The other omitted tools are screenshots, scrolling, find, tabs, uploads and downloads, console and network reads, and JavaScript execution. The driver also lacks modifier keys on clicks, support for more than one tab, and cleanup after Ctrl-C, so in TypeScript the temporary profile directory is left behind. According to the quickstart's README, a production driver needs most of what the example leaves out, and the SDK guide "Running a browser toolset safely" covers each part.